Every piece of a vineyard's harvest-planning tool already lives in AWS, and its developer, who prototyped against the Claude API, asks two things: who runs the machines that would serve the model, and whether his request format must be redesigned.

Claude in Amazon Bedrock answers both. It runs on AWS-managed infrastructure with zero operator access, meaning Anthropic personnel have no access to the inference infrastructure. This is what allows applications, including sensitive ones, to be built entirely inside the AWS security boundary.

The request format carries over, because the service uses the same Messages API shape as the Claude API. His calls go to `/anthropic/v1/messages` on the `bedrock-mantle` endpoint, with AWS-native authentication and billing. Claude Platform on AWS is a different offering, operated by Anthropic.